Four small teams at a drone-surveying company each wrote their own Claude spend importer, in C#, Go, Java and PHP. A code reviewer keeps rejecting field names that look like typos, yet the spellings really vary by SDK for project reports in the Usage and Cost Analytics API and the Claude Enterprise Analytics API.

| API field | C# and Go | Java | PHP |
| --- | --- | --- | --- |
| `claude_project_id` | `ClaudeProjectID` | `claudeProjectId` | `claudeProjectID` |
| `project_id` | `ProjectID` | `projectId` | `projectID` |
| `project_name` | `ProjectName` | `projectName` | `projectName` |
| `time_bucket_width` | `TimeBucketWidth` | `timeBucketWidth` | `timeBucketWidth` |

C# and Go also capitalize `Amount`, `Usage` and `Cost`. Java and PHP agree until an ID is involved, where Java ends in `Id` and PHP in `ID`. Grouping these reports by claude.ai project or project tag is in beta and limited to Claude Enterprise organizations with access to project tags.